Suppose a training team wants finished Claude Academy courses (Anthropic's courses on using Claude) to appear in its learning management system, to be lined up against its own departments, or to prompt recognition for members who earn a badge. Each of those needs points to the Claude Academy enrollments endpoint of the Admin API, which is limited to Claude Enterprise organizations and unavailable when HIPAA readiness is enabled. If the team just wants to view the organization's report and write no code, the feature to find is **Org reports** inside Claude Academy.